**What happens between sending a message and getting a reply**

A message such as "Summarize this long text:" followed by a long passage does not cause Claude to start writing immediately. The prompt is first tokenized, each token then receives an embedding, and context is added from the surrounding text. Only after those three stages does output text get generated. Together, these are the four steps of Claude's request processing, and they explain what prompt caching saves for applications using Claude with Amazon Bedrock.